A spreadsheet that maps employees to departments is how a developer at a paint manufacturer planned to apply team-specific rules to Claude requests. He also wants to know which app each request came from.

Inference hooks, limited to Claude Enterprise organizations, put both in the prompt frame, the JSON that Anthropic posts to the organization's allow-or-deny AI security server before inference:

```json
{
  "actor": {
    "type": "user",
    "id": "user_01AbCdEfGhIjKlMnOpQrStUv",
    "email_address": "alice@example.com",
    "groups": [{ "name": "Finance" }]
  },
  "source": {
    "application": "claude-ai",
    "client": "web"
  }
}
```

`actor` says who the request is attributed to. Its `id` stays stable across requests for the same account, and each `groups` entry names one group. `id`, `email_address`, and `groups` can each be null. A null `groups` means unknown, not empty, so it needs a default policy. In `source`, `application` is the Claude product and `client` is the kind of app.